Claude Fable 5 and Claude Mythos 5, two models that Anthropic announced together, have the same price. Each costs $10 per million input tokens and $50 per million output tokens. Tokens are the units of text that a model processes: input tokens are the text sent to the model, and output tokens are the text that it generates. Their model IDs are `claude-fable-5` and `claude-mythos-5`.